**Worked example: finding out who received a member's plugin**

An administrator of a Claude Enterprise organization wants to know who has been given a plugin that one member owns. In the Plugins API this information is held in shares, which exist only on member-owned plugins. The endpoint is `GET /v1/organizations/plugins/{plugin_id}/shares`, and an Enterprise Admin API key with `read:plugins` can call it. In the Python SDK:

```python
client = anthropic.Anthropic()

shares = client.organization.plugins.shares.list("plugin_01Mr2wP7sU3aJ8vX5cY6nS9t")

for share in shares:
    print(f"plugin_id: {share.plugin_id}")
```

The `for` loop requests further pages on its own as it needs them. The underlying HTTP response contains one share:

```json
{
  "data": [
    {
      "type": "plugin_share",
      "plugin_id": "plugin_01Mr2wP7sU3aJ8vX5cY6nS9t",
      "target": { "type": "organization_member", "user_id": "user_01WCz9BvGLdMYRUMmcAxMWvW" },
      "granted_at": "2026-08-20T15:12:00Z"
    }
  ],
  "next_page": null
}
```

The `target` says that the owner shared with one named member. Two other target types exist: `rbac_group` for a group and `organization` for every member. The `target_type` filter narrows the list by these types, and results arrive with the latest `granted_at` first.

The administrator reads the timestamp with care. It is the moment the share was given, unless the owner changed the share afterward in claude.ai, in which case it is the moment of that change.

The entry also does not prove that the named member has access today. A share on the list takes effect only while the organization has that kind of sharing turned on in claude.ai. The administrator cannot revoke or edit the share through this API, because shares are read-only here.